After a week of checking, the lone developer of a crossword clue generator still can't explain why one prompt ends in a refusal. The request goes to the Claude API with server-side fallback, the beta (`server-side-fallback-2026-07-01`) under which the API retries a refused request on another model. Her draft message to support holds a screenshot of the app's error screen and little else.

Support needs two specific items for a server-side fallback problem. The first is the request ID of the affected call. The second is the `stop_details` value from that call's response. She replaces the screenshot with both.

Before sending, she can read `stop_details` together with `usage.iterations` herself. A `fallback_message` entry means that a fallback model ran and also declined, and a model named in `recommended_model` was rate limited or overloaded.